A developer working on a travel-booking chatbot uses Claude through Amazon Bedrock with Anthropic's enterprise safeguards. She has been writing an internal runbook by copying details on controls and retention from Anthropic's guide, and one control looks different in her Bedrock deployment.

A gap like this can occur. Enterprise Frontier Safeguards (EFS) on Amazon Bedrock is in beta, and for as long as the beta runs, some controls and data retention on Bedrock may not match the description in Anthropic's EFS guide. The party to ask for details is AWS.

She sends AWS a question about the control she noticed. Because data retention can differ as well, she adds a second question about how it works for her Bedrock deployment. The runbook's copied entries get marked as unconfirmed until AWS replies, and AWS's answers then take their place.